**Who cancelled the job?**

A marketing-analytics tool keeps an activity log of background jobs. For each halted job it writes "cancelled by the assistant," and one of those entries turned out to be a nightly script archiving old sessions.

The jobs are workflow runs in Claude Managed Agents (beta), executions of programs an agent writes to run many agents. The halted ones ended with this `result` on `workflow_run.status_ended`:

```json
{"type": "stopped"}
```

A `stopped` result appears when the agent stopped the run or when the session was archived, and the event doesn't tell you which happened. Those two shouldn't be treated as the only possible causes either, so an either-or branch is too narrow. Log a neutral "stopped," and if the cause matters, consult the app's own record of archives and stop requests.